Tool result clearing, the `clear_tool_uses_20250919` strategy in the Claude API's context editing beta (header `context-management-2025-06-27`), interacts with prompt caching in a cycle. Every clearing invalidates cached prefixes and incurs cache write costs, and subsequent requests can then reuse the newly cached prefix. A clearing should therefore remove enough tokens to justify the invalidation. The `clear_at_least` parameter sets the minimum number of tokens cleared each time:

```python
{
    "type": "clear_tool_uses_20250919",
    "clear_at_least": {"type": "input_tokens", "value": 5000},
}
```